When Anthropic has verified a developer's identity, that developer's plugins can be shown in the Claude marketplace with the developer tier Verified. The label concerns who the developer is. One plugin that holds this tier is Markifact's tool for working with Facebook Ads in Claude, listed as Facebook Ads by Markifact.